**Q: I want a program that sits in my company's regular Zoom meetings and records them. Zoom has a Meeting SDK and a Video SDK. Which one is meant for that?**

The Meeting SDK for Linux is the one built for that job, according to the `meeting-sdk/linux` skill in the partner-built Zoom plugin for Claude (GitHub repository anthropics/knowledge-work-plugins). The skill separates the two SDKs by purpose. The Zoom Meeting SDK for Linux joins existing meetings as a bot. It runs headless, meaning it has no user interface, and the bot shows up in the meeting as a visible participant. The Zoom Video SDK serves a different goal: hosting custom video sessions, where the program is a session participant and a custom UI is optional. A recorder for meetings that already exist falls under the Meeting SDK.